**Troubleshooting: Claude Opus 5.6 returns 403 after you add a location**

*Applies to Claude Models on Google Cloud (Google managed), which Google runs within Agent Platform.*

**Symptom.** Requests to `claude-opus-5-6` succeed in `global`. After you start using a second location, such as `us`, they return a 403 error whose message includes `requires data sharing`.

**Cause.** Claude Opus 5.6 is a Covered Model, a class of models that requires 30-day data retention unless you qualify for zero data retention. Turning on data sharing meets that requirement, and one setup step is repeated for each location. Projects approved to use the model with zero data retention are exempt.

**Warning.** Data sharing gives Anthropic access to your prompts to this model and its responses. If you need zero data retention, leave it off and contact your Google Cloud or Anthropic account team.

**Fix.** These steps assume that you already consented to the Advanced AI Safety Addendum in Model Garden and enabled the model. With a private offer, accepted in Cloud Marketplace, you enable the model's location with the `enableModel` API.

1. Send a `setPublisherModelConfig` request for `claude-opus-5-6` in the new location.
2. Set `publisherModelConfig.dataSharingEnabledProvider` to `ANTHROPIC`.
3. Set `updateMask` to `dataSharingEnabledProvider`. Omitting it replaces your other settings for the model, such as logging.

**Still blocked?** VPC Service Controls blocks data sharing by default. If it protects your project, file a support case with Google Cloud to allow data sharing.

**Before the next expansion.** Look up the model's regional coverage first. To see the Claude models on offer in a given region, and when each retires, open Google Cloud's page titled "Anthropic Claude models on Agent Platform" at https://docs.cloud.google.com/gemini-enterprise-agent-platform/models/partner-models/claude.